MTok, short for one million tokens, is the unit in which Claude's Message Batches API states its per-model prices, so $5 / MTok means $5 for every million tokens. All batch usage is charged at half the standard Claude API price. Every listed model also follows one ratio: batch output costs five times as much as batch input. Claude Sonnet 5.6 shows it at $1 input and $5 output per MTok, and Claude Fable 5.2 at $4 and $20.